A mod author tries to switch conversation summarizing back on from inside her Claude Code mod, after it was turned off elsewhere, and finds that her change does nothing. A tester on her team asks what happens when the model is asked to summarize but replies without a summary.

Claude Code 2.1.311 answers both. It changed `DISABLE_COMPACT`, when set in settings files or through a mod's `$.env.set`, so that it can only turn compaction off, not back on. Her mod therefore cannot re-enable compaction that way. The release also improved compaction itself: when the model's reply has no summary in it, Claude Code now usually asks for the summary once more before it replaces the conversation.